`workspace_role` is a field on every entry that the Claude API's beta List Workspaces For Service Account endpoint returns (`GET /v1/organizations/service_accounts/{service_account_id}/workspaces`). It states the role that the service account holds in the workspace that the entry describes. One example value is `workspace_admin`, shown in this excerpt of an entry:

```json
{
  "workspace_id": "workspace_id",
  "workspace_role": "workspace_admin"
}
```

Because the role is attached to each entry, it is reported workspace by workspace.